Before linking his project tools to Claude, an event planner named Kofi wants to know which tools are supported and whether Claude would only read from them or also change things. He has been guessing from forum posts. The Connectors Directory answers both questions. It lists the available connectors, which are links that let Claude retrieve data and take actions in an app or service. Each connector has its own page detailing use cases, read/write capabilities and availability. Kofi can browse the directory on Claude, Claude Desktop, or Claude for iOS and Android.

If one of his tools has no entry there, he still has options: Claude users can add custom connectors, or connect to any service that supports MCP.